**`max_wait_seconds` on the wait tool (Claude Messages API)**

`max_wait_seconds` is an optional number on the wait tool definition (`type: "wait_20261101"`, `name: "wait"`) in the `tools` array of a `POST /v1/messages` request. The wait tool is what the model calls when it has nothing to do until a running tool call has a result. The parameter sets the longest that one wait may last, in seconds, with a minimum of 1 and a maximum of 86400. The model is told the limit. The API does not enforce it, so your own code must end the wait.

```json
{"type": "wait_20261101", "name": "wait", "max_wait_seconds": 600}
```